An online bookshop's storefront runs on PHP while its warehouse tooling is written in C#. Both teams want their stock-reconciliation agents to have tool calls evaluated by the server, and the PHP developer's editor offers no matching class in the version installed last season.

The class depends on the SDK release. For Claude Managed Agents, the `auto` permission policy (the server runs, denies or pauses each tool call) is available as a type in the PHP SDK from version 0.48.0:

```php
permissionPolicy: BetaManagedAgentsAutoPolicy::with()
```

The C# SDK has it from version 12.48.0:

```csharp
PermissionPolicy = new BetaManagedAgentsAutoPolicy()
```

A team on an earlier release can upgrade, or it can build the request with cURL or `ant`, where the policy is the JSON `{"type": "auto"}`. Calls that the server judges safe under `auto` run without human review, so tools that need sign-off should use `always_ask`.